`/corporate-legal:written-consent` is the command in Anthropic's corporate-legal plugin for drafting written consents in lieu of a meeting. It handles precedent search, state-law confirmation and the scope warning for major one-off actions. The plugin's board-minutes skill, which drafts minutes of board and committee meetings, sends users to this separate command when a written consent is what they need.